**Q: How do I see the statuses that a Linear team's issues can be in, and can I add a new one through the API?**

Linear calls these workflow states, and they are looked up per team. According to the linear-api skill reference in Anthropic's claude-tag-plugins repository, the Linear GraphQL API returns them like this:

```graphql
{ team(id: "ENG") { states { nodes { id name type color position } } } }
```

Every state has a `type`, which takes one of seven values: `backlog`, `unstarted`, `started`, `completed`, `canceled`, `triage` or `duplicate`. You can add a state with `workflowStateCreate(input: {teamId, name, type, color, position})`, where `teamId` must be the team's UUID. Existing states are edited with `workflowStateUpdate(id, input)` and archived with `workflowStateArchive(id)`.